Every Cyber Verification Program (CVP) application, whatever the tier, includes a description of your security work: what your team does and how you'll use Claude. For Defense Access, the CVP tier for work such as security operations, incident response, and malware analysis, the applicant goes through three steps. You complete identity verification (business verification in the case of organizations), describe your security work, and accept the terms.